Anyone estimating the bill for a long agent job needs to know what a published cost includes. In Anthropic's internal defect-search figures, two items are added together: session runtime, and tokens priced with prompt caching. Runtime was tiny in the solo runs of Claude Fable 5.2, below 0.2% of the cost of a run, and those figures exclude it. Choosing the 1-hour cache duration raises the price of cache writes above the 5-minute rate. The sum of tokens and runtime is the list cost of Claude Managed Agents sessions.